**A prospect emailed "we're moving forward" and I got excited. Will crm-autopilot bump the deal to won for me?**

It is told not to. Anthropic's `crm-autopilot` skill, part of the small-business plugin, instructs Claude not to change `dealstage`, the deal's pipeline stage, based on email language like that. Customers also say "we're moving forward" about an evaluation or a procurement step, owners have context the skill lacks, and auto-advancing a stage is destructive to the pipeline. Claude instead flags the email as evidence, states the current stage, and holds the write until you give an explicit go-ahead. In the skill's example, it notes that the stage is "Proposal Sent," asks whether to advance it, and adds: "I won't change stage without your explicit go-ahead."